**Q: I'm building two helper subagents with the Claude Agent SDK. One should run my tests and explain failures. The other should refactor files but never execute anything. What do I put in each tool list?**

Both jobs match common combinations for a subagent's `tools` field, which limits what that subagent can do.

| Job | `tools` | What it allows |
| :- | :- | :- |
| Test execution | `Bash`, `Read`, `Grep` | Running commands and analyzing their output |
| Code modification | `Read`, `Edit`, `Write`, `Grep`, `Glob` | Full read and write access, with no command execution |

The test runner needs `Bash` because that tool runs commands. The refactoring subagent can't execute anything because `Bash` is absent from its list. If you enable `memory` on the test runner, it also gets Read, Write, and Edit.